**Keeping an editable list of servers in the MCP Inspector**

For a personal set of MCP (Model Context Protocol) servers that the Inspector may write to and that you can change from the web UI, use a catalog. You don't have to create it in advance, since a catalog file that does not exist yet is created and seeded. By default its location is `~/.mcp-inspector/mcp.json` or the value of the `MCP_CATALOG_PATH` environment variable. To name the file on the `mcp-inspector` command line, pass `--catalog <path>`.